One output line per agent version, each showing the version and the time it was updated, takes a three-line loop in Anthropic's Java SDK. The agent in question belongs to Claude Managed Agents, where an agent is a versioned object and a changing update adds a version. The loop needs only the agent's ID, and it iterates over the beta listing `client.beta().agents().versions().list(...)` by way of `.autoPager()`.

```java
for (var version : client.beta().agents().versions().list(agent.id()).autoPager()) {
    System.out.println("Version " + version.version() + ": " + version.updatedAt());
}
```